An airline's crew-rostering back end in Java fetches Claude models with a beta enabled during its health check. With the Java SDK for Claude API version `2026-10-21`, the compiler says that the builder method adding the beta can't be found.

The imports explain it. `ModelRetrieveParams` and `ModelListParams` in `com.anthropic.models.models` lose `betas()`, and their builders lose both `betas` and `addBeta`. Beta headers now go through `client.beta().models()`, whose methods take classes of the same names from `com.anthropic.models.beta.models`. The page type moves to that package too:

```java
import com.anthropic.models.beta.models.ModelListPage;
import com.anthropic.models.beta.models.ModelListParams;

ModelListPage page = client.beta().models().list(ModelListParams.builder()
    .addBeta(beta)
    .build());
```

The builder chain reads as it did before. What differs is the two imports, `client.beta().models()` in place of `client.models()`, and the returned type, `BetaModelInfo` rather than `ModelInfo`.